When the Claude Tag connection check reports that a gateway rejects everything, one cause in the gateway sample (anthropics/claude-tag-wif-gateway-sample) is that the check's control token found no mapping and received 403. Having an `organization_principals` entry does not prevent this, since such an entry never matches the reserved control agent. The token has to map to a principal while gaining access to no service. The way to arrange that is an exact pin under `principals` for the control subject, with `allowed_services: []`.